# Evaluating the application, not just the model call

Between a user's input and the moment Claude is called, a production application does a great deal of work. It assembles context, wires up tools, and retries when a request fails. An eval exists to measure whether that whole application works, so the eval runner (the script that feeds each test input to the app) has to pass through all of that code.

A tempting shortcut skips it. A developer finds the system prompt and the model string in the repository, writes a fresh Claude API request with them, and grades the responses. Such an eval never exercises the app's retry logic, tool wiring, context assembly or anything else on the path to Claude, and the claude-api skill's build-eval workflow rules it out.

The governing rule has two parts: choose the invocation that is closest to production, subject to it being safe to run N times in a row, where N is the number of cases. Three invocations are candidates.

1. **The real entry point.** The runner calls the same function or handler that production calls.
2. **The production API or endpoint, with test or mock user IDs.** The real code path runs, while the traffic is attributed to a test account. That keeps it isolated and makes cleanup easy.
3. **A thin test-mode wrapper.** This is the stubbing fallback. It surrounds the entry point and mocks only the dependencies that touch production, such as database writes, outbound emails and external side effects. All other code stays real.

Consider an app that classifies text and returns a label with no side effects: the entry point can be called directly. An app that writes to a database on every request fails the safety condition if called that way, and needs either test IDs or the wrapper.